`doctor`, the diagnostic command of the Claude Enterprise MCP tunnel client, misses two conditions. It passes each check when the tunnel is at capacity, and it also passes when the tunnel client's log shows `exceeds limit 100`. A clean result therefore doesn't rule out either one. If `doctor` reports no failure and the client still never connects, check for both.